A 3D-print farm's job queue gets its tests from a helper agent. That helper has to create files and execute a test command, so removing its write and run tools is not an option, yet the developer does not want it altering the queue logic.

For a test-writer specialist in a Claude Managed Agents (beta) multiagent session, the tools stay enabled and the boundary is drawn in the `system` prompt. In the Python SDK's `client.beta.agents.create(...)` call:

```python
system="Write focused tests for the behavior you are given, run them with the command you are given, and report pass/fail, the relevant output, and the paths of files you added. Do not edit non-test code; if the code under test looks wrong, report that instead."
```

The prompt forbids edits outside test code and routes suspected bugs back to the lead as a report. It also fixes what comes back: pass or fail, the relevant output, and the paths of added files.